A retailer's head of platform engineering counts AI agents running in four departments, built by different teams. One of them being taken over would disrupt orders and cost real money. She needs a security level to name as the company's goal.

Anthropic's guide "Zero Trust for AI Agents" points her to Enterprise, the middle of its three capability tiers, between Foundation and Advanced. The guide says Enterprise is where most organizations should aim, and that it is the target maturity level for any organization operating at significant scale.

Enterprise takes the Foundation controls and adds the depth needed for real-world complexity: larger teams, multiple agentic deployments, and environments where a single compromise carries meaningful business impact. For agent identity, that means issuing X.509 certificates to each agent and managing their rotation and revocation. According to the guide, most organizations will find that Enterprise controls satisfy their risk tolerance.